Zero data retention, abbreviated ZDR, does not extend to every Claude Platform feature. A developer checking which features qualify will find that Skill data is kept under the standard retention policy. The feature that this data belongs to is Agent Skills, which packages instructions and resources for Claude and is not eligible for ZDR.